Halfway through refactoring a parking-meter payment app, a developer tethers her laptop to her phone because the office connection is down. Claude Code, signed in with her company Claude account, now answers with a 403 API error:

```
Your IP address isn't in this organization's allowed range.
```

This is how Claude Code reports a block by the Claude Enterprise IP allowlist, a beta feature that admits users only from listed IP ranges. The web and desktop apps show a page titled **Your current network can’t access this organization** instead, while Claude Code shows the 403 and this message.

The allowlist covers Claude Code when users sign in with their Claude account, and her tethered address isn't on the list. She regains access by connecting through a listed network. Alternatively, an owner or primary owner can add a range in the organization's settings in claude.ai.